After a restaurant group closes one branch and drops a catering service, its communications lead finds leftovers in the system that tracks the brand in AI answers. There is a place that no longer exists, statements that are no longer true, and questions and articles about a service nobody can order. She wants to clear them out from Claude.

Deletion tools are part of the AthenaHQ plugin for Claude. AthenaHQ is a platform for measuring and improving how brands appear across AI answer engines, and the plugin's tool list includes:

- `delete_brand_facts`
- `delete_content`
- `delete_location`
- `delete_pillars`
- `delete_prompt`
- `delete_topic`

These names correspond to items in an AthenaHQ workspace: brand facts, content, locations, content pillars, prompts and topics. The closed branch points to `delete_location`, the outdated statements to `delete_brand_facts`, and the catering questions and articles to `delete_prompt` and `delete_content`.